An intern at a textile importer was asked to check that the sourcing agent stayed within its instructions. After two days she had finished part of one run, and six more had completed in the meantime.

Long sessions in Claude Managed Agents (beta) have too many events for a person to read. One option is an offline reviewer: a job that you run yourself, separate from the sessions it reviews. It has Claude read each session's events after they are written and flag behavior beyond what you granted the agent.

The reviewer is optional, and it looks back at recorded events. The importer could run it over every session and have the intern follow up only on what it flags. For that follow-up, the Claude Console session viewer shows what an agent did in a session.